**Zapia in four stages: problem, launch, range and outlook**

This sequence follows Anthropic's customer case study on Zapia.

**Stage 1: the problem.** Latin American buyers message sellers directly to ask questions and negotiate, and the case study puts WhatsApp's involvement at over 70% of the region's consumer transactions. Businesses struggle to keep pace with so many messages, which makes the practice inefficient despite its convenience.

**Stage 2: the launch.** To streamline this message-based commerce, BrainLogic launched Zapia. BrainLogic is a startup that builds GenAI-first products, meaning products built around generative AI, for Latin Americans. Zapia is an AI assistant using Claude on Google Cloud. Through messaging apps like WhatsApp, it converses naturally in a manner tailored to each consumer's country and region, helping with product discovery, recommendations, purchases and support.

**Stage 3: the range of work.** In customer support, Claude enables Zapia to deal with a variety of service inquiries and pass them to human agents only when necessary. The assistant also reaches past commerce into other localized tasks: schoolwork that uses regional curricula, news summaries and entertainment recommendations.

**Stage 4: the outlook.** BrainLogic CTO Nicolás Loeff predicted that AI will help people in remote regions who lack access to most services but do have a cell phone connection. Such people, he said, can bring their problems to a personal AI assistant and get answers in their own dialect and cultural context. In his view, AI has the potential to democratize high-quality services throughout Latin America, whatever a person's location or economic status.